**Optional field or nullable field for data that may be missing?**

*Some invoices I process with Claude structured outputs have no purchase order number. Should I leave that property out of `required`, or do something else?*

Keep it in `required` and allow `null`. On any model, making every property required and permitting `null` where the input might lack a value is good practice for avoiding lost values.

```json
{
  "type": "object",
  "properties": {
    "po_number": { "type": ["string", "null"] }
  },
  "required": ["po_number"],
  "additionalProperties": false
}
```

Use the type list shown here, because OpenAPI's `nullable` keyword returns a 400 error. One cost applies on Claude 5.5 and earlier models: there, properties that allow `null` count toward the limit on union types, so watch how many you add.